**Q: Agent view in Claude Code shows `login required — run /login`. I just run `/login` every time, right?**

Only when nothing more specific comes after it. In Claude Code's agent view, look first at what follows `login required — run /login`. If it is followed by another known Claude Code error message, apply the fix for that message instead. For example, `Not logged in · Run /status for details` calls for `/status` before `/login`. When no recognized error message follows, run the command that the notice names:

```
/login
```